Suppose a team on Claude Models on Google Cloud (Anthropic managed) requests higher limits for two models with different traffic. The figures it types apply to each chosen model, so the second model's different numbers go into the use-case description field. The figures should reflect the per-minute peak rather than a day's total, with cache-read tokens left out of **Input** because most models don't count them toward input-token limits. These values are entered under **Peak tokens per minute** in the **Request higher limits** form.